**Credentials question: the workflow script can't read them, so how do the agents it launches authenticate to anything? Self-hosted Claude Managed Agents.**

The script and its agents have different access. In dynamic workflows (beta), the script that an agent writes runs under an interpreter that blocks it from credentials, along with files, the network, other programs, environment variables and other sessions. That restriction applies to the script itself.

The agents run as threads of the same session. An agent that the script defines has the tools, the credentials and the permission policies of the session's agent. So if a script defines agents to review documents, they can use what the session's agent can use, under the same permission policies.